**Our bootstrap server sends `inferenceBedrockBaseUrl` to Claude Desktop, but it seems to wait on the user. I thought delivered settings just took effect. Why the approval step?**

In Claude Desktop on 3P (third-party inference), `inferenceBedrockBaseUrl` is a consent-required key. When a bootstrap server delivers the value, it takes effect only once the user approves it. The exception is when machine-scoped device management set that bootstrap server's address; then no approval is needed. The `trustBootstrapDelivery` key overrides this default behavior. Consent applies only to bootstrap delivery: a value placed in an MDM profile, the local configuration file or the Enterprise Admin Console applies without user approval.